Kenji, an architect, has more than one Claude account tied to the same email address. He wants one of them removed and has drafted a message to support that says only, "Please delete my account," followed by his email.

That message leaves out something required. When multiple Claude accounts are associated with the same email address, the user must specify which accounts to delete when contacting Anthropic's support team. Kenji should rewrite his request so it states which account should go.

Being exact matters because deleting a Claude account is permanent. The conversations, projects and other saved data become inaccessible, and the account can't be recovered. Before sending the request, he should export any data he wants to keep from that account on web or desktop.